**What extra fields come back with a tenant usage key, and can I use the billing account in there to allocate last year's costs?**

Use it with care, because it shows only today's account. With a Claude for Government tenant usage key (beta), an Analytics API response adds these to the usual fields:

- `group.organization_id` identifies the row's organization, or is `null` if you don't group by it.
- `organizations` lists each organization the request covers, including excluded ones and ones with no usage, with its `id`, `name`, and `deactivated` status.

Each `organizations` entry also carries `billing_account_id` and `billing_account_name`. They name the billing account that the organization uses today, and earlier usage may have been billed to another account.